Scripts can be the origin of an agent's tool calls in the Claude Managed Agents beta, and when they are, shell use is not limited to a single script: several can use it. A developer looking at shell commands in such a session should therefore allow for more than one script behind them. The sessions that work this way are the ones with async tools.